**How to set up and start using the Workday Developer Agent plugin in Claude Code**

This procedure covers Workday Developer Agent for Claude, the Claude marketplace plugin that makes Workday Developer Agent available from the Claude Code CLI for building Workday Extend apps.

**Prerequisite.** You need a Workday Developer Platform account.

**Installation**

1. Download the Workday Developer CLI, a command-line tool named `wdcli`, from the Workday Developer Portal. Install it and sign in.
2. Install the Workday Developer Agent extension in your IDE, which is either VS Code or Cursor, and sign in there as well.
3. Install the Workday Developer Agent plugin in Claude Code.

Setup involves two sign-ins, one for `wdcli` and one for the IDE extension, and the plugin installation comes after both.

**First use**

4. Open an Extend project in your IDE.
5. Ask Claude for the change you want. The plugin's marketplace listing suggests three prompts to try:
   - "Scaffold a new page in my Extend app"
   - "Add a business object"
   - "Fix this WQL query"

**If the agent can't be reached**

Run the diagnostic command that comes with the plugin:

```
/dev-agent-doctor
```

It checks three things that the installation steps put in place: your `wdcli` install, your sign-in and your IDE extension.